**Fields that come and go between runs**

Kofi's reporting script reads results from stress runs against a warehouse MCP server. It crashes on some runs because a key it expects is absent.

Several blocks in an MCP Inspector load-test summary are conditional. `stoppedEarly` appears when the run ended before its bounds, and it carries a `reason` and a `detail`. The other blocks appear only when the mode that fills them is on: `steps` for a scenario (a weighted mix of calls), `stages` for a stepped run, `intervals` for `--load-interval`, `warmup` for `--load-warmup`, and `openLoop`, `connections`, `churn`, `fanout` and `workers` for their own modes. A default run's summary has none of those mode blocks.

Kofi changes his script to treat these keys as optional. It also checks for `stoppedEarly` first, since its presence means the run was cut short.